**When an MCP webhook client must renew its subscription**

To keep a webhook subscription alive under the Model Context Protocol Events extension (SEP-3415, Final, created 2026-10-05), a client has to repeat `events/subscribe` with the same subscription key before a deadline set by the server, which grants a lifetime anew every time. The deadline is an ISO 8601 timestamp such as `2026-02-19T16:30:00Z`. It SHOULD fall within the lifetime optionally proposed in `ttlMs`, apart from a server's minimum-TTL floor. A `null` deadline means no expiry and no required renewal, and is permitted only after `ttlMs: null`. The deadline field is `refreshBefore`.